Stored transcripts that get replayed into new requests are worth auditing before a switch to Claude API version `2026-10-21`. Scan each assistant turn for a `document` block sitting directly in it, and scan each user turn for a `text` block that has at least one entry in `citations`. Either finding makes that version refuse the request with HTTP 400, whose error type is `invalid_request_error`. The citation check is about non-empty `citations`, and the document check is about direct placement inside the `assistant` message.